**How to question an AI provider: Meir Amiel's checklist**

Salesforce's President and Chief Trust and Infrastructure Officer, Meir Amiel, gave advice to security leaders weighing frontier AI in an interview that Anthropic published on December 18, 2026. The steps below arrange his advice as a procedure.

**1. Assume that the organization will use AI.** Amiel argued that everyone sees AI's generational potential and will find ways to use it. Customers who are given no trusted path will find their own, and mistakes there can introduce real security, privacy, and compliance risks. He concluded that trust belongs at the foundational layer and should not be added after the fact.

**2. Go past policy and examine the architecture.** Amiel recommended asking:
- Who holds the keys?
- Where does the data actually live?
- Can an operator get into a running system without you knowing?
- What happens if the software itself fails or is compromised?

**3. Examine how safety monitoring is built.** Amiel said the construction matters just as much as the monitoring. His questions were:
- What data is being analyzed, and who can access it?
- What gets retained?
- What comes out of the review?
- Where do those signals ultimately live?

**4. Look for specific answers.** Amiel's description of automated review in Claude's Enterprise Frontier Safeguards addresses several of these points. He said the review is designed to be machine-only and ephemeral, that customer content is analyzed in memory for the task and not kept by the review system, and that results are intentionally limited to defined findings and operational signals rather than customer content.

**5. Measure against the goal.** Amiel stated it as strengthening safeguards "without giving up the privacy and control enterprises expect."